An aquarium's exhibit-text agent relies on a folder that its developer mounts from the host machine, and the host folder's name contains `cma-onprem`. Which half of the mount line should change for the upgrade?

Only the right half. When self-hosted Claude Managed Agents on Docker Compose is upgraded from 0.15.0 or earlier with your own Compose files or mounts, paths inside containers change: `/etc/cma-onprem/` becomes `/etc/cma-server/`, and `/run/cma-onprem/` becomes `/run/cma-server/`. Update them in the new `.env`, `compose.config.yaml`, and Compose files, or the server can't find your files.

In a `volumes:` line, the container path comes after the first colon:

```text
Before: /srv/cma-onprem/extra:/etc/cma-onprem/extra
After:  /srv/cma-onprem/extra:/etc/cma-server/extra
```

Leave the host path before that colon as it is. Renaming it makes Docker mount an empty directory.